# Worked Example: One Clinic Case from Intake to Letter

This example follows a clinic student through a new matter with the legal-clinic plugin, part of Anthropic's Claude for Legal. These are the commands in the order the student uses them:

```
/legal-clinic:client-intake
/legal-clinic:deadlines
/legal-clinic:research-start
/legal-clinic:memo
/legal-clinic:draft
/legal-clinic:client-letter
/legal-clinic:client-comms-log
/legal-clinic:status
```

The first command structures the intake and performs cross-area issue spotting, which looks for issues in more than one practice area. With the case open, the student turns to `deadlines`, which tracks the case's due dates and gives malpractice-aware warnings.

Research begins with `research-start`. Its output is a roadmap of statutes, case law and search terms. The student then runs `memo` to get an analysis memo scaffolded on IRAC (issue, rule, application, conclusion), with the research gaps flagged. When the matter calls for a common clinic document, `draft` supplies a first draft.

To write to the client, the student uses `client-letter`. It handles routine client correspondence from templates and is backed by the client-letter and plain-language-letters skills. After the letter has been reviewed and sent, `client-comms-log` adds the communication to the case's append-only record.

Finally, the professor asks how the case is going. The `status` command tailors case status to its audience, and the student picks the professor version. The other two options are client and court-ready.

Each output along the way is a draft for attorney review. A lawyer reviews, verifies and takes professional responsibility for anything that goes out.